**Q: I set up subagents to check each claim in a report. Can I count on every claim getting checked and the results verified?**

No such guarantee exists. With subagents in the Claude Agent SDK, Claude is the orchestrator and decides turn by turn what to delegate to its workers. Nothing ensures that it delegates every piece, combines the results at the end, or verifies anything.

When those steps must happen, use a dynamic workflow. Claude writes a JavaScript orchestration script that the Claude Code runtime executes, so every claim gets the same treatment and verification runs because the script says so. The tradeoff is higher token use. You need Claude Code v2.1.154 or later, which Python's `claude-agent-sdk` 0.2.90 and later include.